HIPAA readiness is one of two data handling items for which interleaved thinking has the status Eligible on Claude Platform, and the applicable endpoint is `/v1/messages`. The other item is zero data retention, where restrictions apply to Covered Models. Interleaved thinking is the thinking that Claude does after a tool returns, so that each step of an agent builds on the last result.